**My plan: generate a long random string for `ANTHROPIC_WORK_SECRET` and bake it into our worker image. Sound right?**

Both halves of that plan are mistaken. In self-hosted Claude Managed Agents, the work secret is not a value you generate. Anthropic issues it per session, as the `secret` on the work item that a worker claims. If your worker runs tools in-process, it picks the secret up from the work item on its own. Forwarding is needed only in the sandbox-per-session pattern.

An image is also one of the places the secret must never go, along with shared volumes and logs. The value posts its session's events and reads and writes the memory stores attached to that session, so it belongs only in the sandbox serving that session.